A container port's scheduling app keeps one column labeled "channel ID" and fills it with values copied from Slack. The developer now wants to read Claude's settings for those channels and wonders whether that column is enough.

It isn't. The Claude Tag API, a beta for Claude Enterprise organizations only, has its own identifiers: a channel's starts with `slch_` and a workspace's starts with `slws_`. Get Slack Channel takes the `slch_` ID, and Get Slack Workspace takes the `slws_` ID. These IDs are separate from the ones that Slack assigns.

The app needs a second column, and that column must allow blanks. A channel or workspace receives its Claude Tag ID only when it is set up, which means that Claude Tag holds a settings record for it. A berth channel without such a record has no `slch_` ID to store.